Dana runs security operations at a shipping company. When something odd happens in a Claude Cowork session, she messages the employee and asks for screenshots, then pieces a timeline together by hand a day later. Her team already watches every other system from one set of dashboards.

OpenTelemetry (OTel) monitoring for Claude Cowork, available on Team and Enterprise plans, replaces that routine. It delivers structured Cowork events as a real-time stream into the SIEM (security event monitoring) and observability tools a team already runs. It suits four jobs: security monitoring and incident investigation, following tool and file access patterns across an organization, analyzing cost and performance, and building dashboards and alerts in an existing pipeline. Dana gets it started by having an admin enter the company's collector URL as the OTLP endpoint under **Organization settings > Cowork**.